**Name alone and `.output` in Claude Approvals conditions**

The name-alone form and the `.output` form both read what a classifier answered about a pull request. A classifier's name by itself reads its only output. Adding a dot and an output's name reads that one output, and this form is required when the definition has several.

```text
"repo/change_risk <= medium"
"repo/api_review.breaking = yes"
```

The first condition reads the single output of `repo/change_risk`. The second reads the output `breaking` of `repo/api_review`. Claude Approvals is in public beta on Team and Enterprise plans.